Teams that want policy instructions for Claude to travel with their code can commit them inside the repository, while those wanting organization-wide reach can distribute them through a plugin. Anthropic's AI-native SDLC playbook describes both routes. The in-repo location follows this pattern:

```
.claude/skills/<name>/
```

Either way, what gets delivered is a folder holding one key file with two parts: frontmatter stating when the instructions trigger and a body stating what to do. That file is `SKILL.md`, and the folder around it is what the playbook calls a skill.